Claude Science's database skills are pre-built Python skills in Anthropic's research app that run code rather than retrieve documents. For that reason Claude can chain them inside a single analysis: pull a gene's variants from one database, cross-reference drug interactions in another, and check expression across cell types in a third. Each skill is open source, so computational teams can inspect the query logic, pin versions, or extend a skill with their organization's own filters and output formats.